**File tools refuse an edit in bypass permissions mode**

Claude's file tools can decline to create or modify a file on an SSH host even though the session is in bypass permissions mode. The same refusal occurs in a folder listed as writable when that folder lies within a read-only one. Both results come from the read-only rules that Claude Desktop 2.31226.0 or later gives Claude Code on Linux and macOS hosts, wherever those rules are in force, for an `allowedWorkspaceFolders` entry whose `mode` is `ro`.